Skills and tool search differ in what they defer, though they follow one principle for scaling a Claude API agent. Tool search defers tool schemas: Claude searches the tool set and loads the relevant ones. Skills defer task-specific instructions: a skill's description is in context by default, and Claude reads the full `SKILL.md` when the task needs it. In each case the fixed context stays small and the detail arrives on demand.